# Worked Example: One Federation Rule in Anthropic's Organization API

An administrator wants to create a federation rule with Anthropic's beta Organization API, add a workspace to it, and archive it later. She holds an Admin API key, but the federation issuer, federation rule and federation rule workspace endpoints don't accept Admin API keys. They require an OAuth access token with the `org:admin` scope. A workload identity federation (WIF) rule can supply such a token, and so can a login command, which is the route she takes:

```
ant auth login --scope org:admin
```

With that token, she lists the existing federation rules, creates the new one, and then fetches it by ID:

```
GET /v1/organizations/federation_rules
POST /v1/organizations/federation_rules
GET /v1/organizations/federation_rules/{federation_rule_id}
```

Next she adds a workspace to the rule with Add Federation Rule Workspace. To check the result, she calls List Federation Rule Workspaces, which lists the rule's workspaces from the same path with a `GET`:

```
POST /v1/organizations/federation_rules/{federation_rule_id}/workspaces
GET /v1/organizations/federation_rules/{federation_rule_id}/workspaces
```

Some time later the rule needs a change, so she updates it with a `POST` to its own path:

```
POST /v1/organizations/federation_rules/{federation_rule_id}
```

When she is finished with the rule, she archives it:

```
POST /v1/organizations/federation_rules/{federation_rule_id}/archive
```

All seven requests need an `org:admin` OAuth access token. Her Admin API key would not have been accepted for any of them.